**Personal dictionaries and Claude Code spell checking**

Your checker's personal dictionary is where you add words that Claude Code should stop underlining in the prompt input. Claude Code keeps no word list of its own; a word is misspelled when the checker it runs (aspell, hunspell, or ispell) says so. Follow that program's own documentation to add the word, then restart Claude Code, which picks up the new entry only after a restart.